**`$.process.run` limits**

`$.process.run` is a mods API method available to Claude Code mods, and it has a time limit and an output limit. Its timeout is 30 seconds by default and can be 10 minutes at most. `stdout` and `stderr` are each capped at 4 MiB. When one of them was cut, the matching flag is `true`: `isStdoutTruncated` for `stdout` and `isStderrTruncated` for `stderr`.